**Why `https://auth.claude.com` belongs in your security policy**

`https://auth.claude.com` is one of two values your server should allow so that form posts can redirect during Claude's beta connector sign-up. The other is the origin of the `redirect_uri` that Claude uses. If they're absent, the redirect can be blocked, and the person submits a form yet remains on your page. Both go in the `form-action` directive of your Content Security Policy, if your policy has that directive.